**One of my Claude Code memory files has a `modified` field that I never added. Where does it come from, and what's it for?**

Claude Code adds it. Whenever Claude writes an auto memory file (one of the notes it keeps for itself between sessions) that begins with YAML frontmatter, Claude Code stores the time of that write in a frontmatter field named `modified`, formatted as an ISO 8601 timestamp. Its job is to show how current the remembered fact is. You can check it while reviewing your memory files, and Claude sees it too when it reads that memory back. The condition matters: this applies to memory files that start with YAML frontmatter.